A rollout script at a parcel-locker operator rewrites Claude's Slack instructions everywhere to mention a renamed service. All the updates pass except one, although that same configuration shows up in the listing and reads without trouble. It is the one that appeared when the company set up its pager rotation.

That is the Claude Tag on-call Bundle, which claude.ai attaches as part of an on-call setup. The Claude Tag API (beta, limited to Claude Enterprise organizations) lets a caller list and read it. Any change to its contents, which are its instructions, repositories, plugins, credentials and domain entries, returns `400` with `bundle_on_call`. Attaching or detaching it also returns `400`.

The script should treat `bundle_on_call` as a skip, record the Bundle, and leave the edit to someone who can change it in claude.ai, such as an organization owner or a Claude Tag admin.